# Worked example: following one weather call from request to arguments

A user asks about San Francisco's weather, and the application offers Claude a single tool. This Python SDK request to the Claude API uses `claude-opus-5-6` and turns on strict tool use, the feature that makes Claude's tool inputs follow a tool's JSON Schema.

```python
import anthropic

client = anthropic.Anthropic()

response = client.messages.create(
    model="claude-opus-5-6",
    max_tokens=1024,
    messages=[{"role": "user", "content": "What's the weather like in San Francisco?"}],
    tools=[
        {
            "name": "get_weather",
            "description": "Get the current weather in a given location",
            "strict": True,
            "input_schema": {
                "type": "object",
                "properties": {
                    "location": {"type": "string"},
                    "unit": {"type": "string", "enum": ["celsius", "fahrenheit"]},
                },
                "required": ["location"],
                "additionalProperties": False,
            },
        }
    ],
)
print(response.content)
```

**The request.** The tool definition has four top-level keys: `name`, `description`, `strict` and `input_schema`. The `strict` flag is a sibling of the schema, and setting it to true causes the tool's parameters to be validated so that the weather function receives arguments of the right types.

**The response.** Claude's call arrives as a `tool_use` block in the content list, and the validated arguments are at `response.content[x].input`:

```json
{
  "type": "tool_use",
  "name": "get_weather",
  "input": {
    "location": "San Francisco, CA"
  }
}
```

The input includes `location`, which the schema lists as required. It leaves out `unit`, and that still conforms, since `unit` is not in the `required` list.

**The condition.** Check the stop reason before calling the weather function. When it is `tool_use`, two guarantees apply: `input` strictly follows `input_schema`, and `name` is a valid tool name, drawn from the tools provided in the request or from server tools. Those guarantees are tied to that stop reason, so the application runs the call only in that case.